To modernize the manifest and component of an SAPUI5 or OpenUI5 app, a user of the UI5 Modernization plugin (listed in the claude.com marketplace) turns to `/fix-manifest-json` and `/fix-component-async`. Resolving module dependencies is a different category with its own two skills, `/fix-cyclic-deps` and `/fix-pseudo-modules`. All four rely on the UI5 linter for detection as well as verification.